**Q: The analytics platform rejected the save. Will Claude tweak the holdings so it goes through?**

The portfolio-rebalance-review skill in Anthropic's Claude for Financial Advisors plugin forbids that. To get past a rejection, Claude may not drop a position, merge holdings, substitute a proxy the advisor didn't name, or adjust a weight. It is told to report the failure with whatever the platform said, skip the analytics for that review, and keep the data pulled in Step 1. If the platform rejects one account rather than the whole household, Claude offers to leave that account out, with the total visibly adjusted, and analyze the rest. That choice is the advisor's, and the account itself is never reshaped.